**Moving between stages of the Agent SDK guided demo**

Advancing the agent-sdk-workshop guided demo from one stage to the next takes one edit and one rerun. Three boolean toggles, each off (`False`) at the start, control the Python Claude Agent SDK agent, and turning on tools looks like this:

```python
ENABLE_TOOLS = True
```

That line, along with `ENABLE_SUBAGENTS` and a third switch, lives in `config.py`, the one file a participant changes. After saving, rerun from the repository root and hit Enter for the built-in Tinplate Merchant Systems briefing request. The command is `./workshop demo`, and `python 01-guided-demo/agent.py` is the alternative.